# Decision guide: how to mark a message your application sends (TypeScript Agent SDK)

An `SDKUserMessage` in the TypeScript Agent SDK can carry `origin`, a field that records where the message came from. An application may set only two kinds of `origin`, and text the user didn't write takes a third route with no `origin` at all. Choose by asking who wrote the text.

**The user typed it.** Set `origin` to `{ kind: "human" }`. If you omit it, Claude still reads the message as the user's, but checks that require a human-typed prompt, such as the `ultracode` workflow keyword, don't accept the message.

**It is a scheduled run that your application declares.** Set `origin` to `{ kind: "task-notification", subkind: "scheduled-trigger" }`, which requires TypeScript Agent SDK v0.3.280 or later. The `task-notification` kind is the one that also marks synthetic turns injected for deliveries that arrive without a fresh user prompt, such as a finished background task. Its optional `subkind` says what raised the notification, with the values `scheduled-trigger`, `peer-send-message` and `external-event`, and the origin can also carry `fireReason` and `runId`. Of these subkinds, `scheduled-trigger` is the one for your application to set.

**Someone else wrote it, such as a fetched page or another agent.** Send the text as its own message, set `isSynthetic` to `true` and leave `origin` unset. Set `client_composed` to `true` as well, so that text beginning with `/` doesn't run as a command.

**Another kind looks like a closer match.** Leave the remaining kinds to Claude Code and Anthropic servers. If your application sets one of them, Claude reads the message as the user's by default.